Planning a quarter's work for an HR onboarding suite, a tech lead lists the places where a declined request could stall the product: a policy chat, live-typed answers, a retry path that uses credit tokens, and bulk handbook rewrites. She wants working illustrations to hand to each owner.

Claude Platform's refusals and fallback examples show refusal handling and fallback (moving a request to another model) in use, with a sample and its result. Four examples line up with her list:

- "Retrying a refused request on another model" detects a refusal in your own code and continues on a second model.
- "Streaming a response with server-side fallback" marks where another model takes over.
- "Recovering from a rejected fallback credit retry" steps down through simpler retries without running server tools twice.
- "Retrying refused batch requests" sends them to another model in a second batch.